**The two ways of working in Claude Cowork**

Claude Cowork, where users delegate complete, multi-step work to Claude, supports two ways of working. In the first, the user works alongside Claude and provides input on the task. In the second, tasks run on a schedule while the user focuses on other priorities. The choice depends on whether the user wants to contribute to the work or would rather put their attention elsewhere.